`brew install anthropics/tap/ant` puts the `ant` CLI, the command-line tool for the Claude API, on a Mac through Homebrew:

```bash
brew install anthropics/tap/ant
```

The Homebrew route is for macOS. A second installer, run with curl, covers more systems: macOS, Linux and WSL (Windows Subsystem for Linux).

```bash
curl -fsSL https://platform.claude.com/install/ant.sh | sh
```

Mac users can pick either command, and Linux or WSL users choosing between these two take the curl one.